Anthropic's 2026 Agentic Coding Trends Report forecasts where an engineer's value will lie in 2026. It names four areas: system architecture design, agent coordination, quality evaluation and strategic problem decomposition. The report adds that engineers who master orchestration, meaning the direction of AI agents that write code, can shepherd multiple features through development simultaneously. In its view, this lets them apply their judgment across a broader scope than individual implementation previously allowed.